**Beginner question: each `anthropic_access` event has both `accessed_at` and `created_at`. Which one tells me when the person at Anthropic looked?**

`accessed_at`. In Access Transparency events on the Compliance API Activity Feed, that field holds the time the access occurred, which might be up to 2 business days before the activity becomes visible to you. `created_at` holds the time Anthropic recorded the event. The event usually appears in the feed shortly after `created_at`, though it can take up to 2 business days.

```json
{
  "type": "anthropic_access",
  "created_at": "2026-06-08T17:12:09.812446Z",
  "accessed_at": "2026-06-08T17:12:06.478035Z"
}
```

In this shortened event, the view took place at 17:12:06 and was recorded at 17:12:09. Neither field states when the event became visible in your feed.